**Q: No identity provider is involved in Claude-issued auth, so what controls what a connector can reach? Is it wide open?**

Two things govern it. Claude-issued auth is the beta option of Enterprise-managed auth (Team and Enterprise plans) in which Claude signs members into a connector directly. Under it, access decisions, scoping, and the data each connector can reach are governed by your organization's Claude settings and by the connected service's permissions. On the Claude side, you pick which roles get the connector and which permissions Claude can request when members connect. The connected service, which a third party operates under its own terms, applies its own permissions.